Priya leads a small backend team at a logistics startup. Her developers finish a change, submit it for merging, and then lose time waiting for someone to look it over, patch the small problems, and sign off. She wants them to move on to the next task instead.

Anthropic introduced Claude Ship for this part of the work. A pull request is a proposed code change submitted for review before it is merged, and with Claude Ship, Claude can do three things with one: review it, fix it, and approve it. Approval has a condition. Claude approves only the pull requests that a team's policy allows, so the policy of Priya's team determines which ones qualify. Anthropic's announcement describes the developer's side in one line: "Open a pull request and get back to building."